`FIRST_RUN_MAX_TURNS`, `FOLLOW_UP_MAX_TURNS`, `FIRST_RUN_BUDGET_USD` and `FOLLOW_UP_BUDGET_USD` hold the caps for the Claude Cookbook scheduled repository reviewer, a Python Claude Agent SDK recipe running `claude-sonnet-5`. The baseline review gets 20 turns and $0.25; resumed follow-ups get 14 turns and $0.20. A run can still end over its budget, since it stops only after spend has exceeded the cap.

```python
FIRST_RUN_BUDGET_USD = 0.25
FOLLOW_UP_BUDGET_USD = 0.20
FIRST_RUN_MAX_TURNS = 20
FOLLOW_UP_MAX_TURNS = 14
```